`thread_fingerprint_mismatch` is one of the 400 errors that a retry can return under client-side fallback, the beta Claude Platform feature in which SDK middleware resends a refused request to models the developer lists. Its remedy is to follow client-side fallback's rules for message threads. Other 400 errors on a retry are usually handled by changing the named field on the fallback entry, either to a new value or to `null`.